**Skill directories, memory store files and vault files in `ant apply`**

`ant apply`, the sync command of Anthropic's `ant` CLI (2.18.0 or later), reads three of its Managed Agents resource kinds in these forms. A skill is a directory with `SKILL.md` at its root. A memory store is a YAML file. A vault file holds only `display_name`, plus metadata: it defines the container and never a credential.

```
skills/pr-summary/SKILL.md
memory_stores/notes.yaml
vaults/team.yaml
```